A hard irreversibility gate is the condition attached to one connector that Anthropic wants for its legal plugins: court e-filing, covering PACER write and state e-filing. Other requests are matched to a task. Diligence in `corporate-legal` would gain virtual data room (VDR) access through SS&C Intralinks / Datasite. The eDiscovery workflow in `litigation-legal` would use Relativity / Everlaw beyond read. Bar prep in `law-student` would draw on state bar CLE trackers, and research and drafting in every plugin would draw on Thomson Reuters (CoCounsel, Practical Law, Westlaw). These are entries in the wanted list of Claude for Legal's CONNECTORS.md.